**Handling `replayed: true` in display and in block building**

`replayed: true` is a marker that a stream delta can carry in Resumable Messages, a Claude Platform beta. It affects two jobs differently. For the display, skip the delta when its output has already been shown, which prevents a duplicate. For assembling the content block, skip nothing: the block is built from every delta, the replayed ones included.